**macOS as an `ant` worker host**

macOS can host the `ant` worker for a Claude Managed Agents self-hosted sandbox (beta), with several adjustments. Its root volume is read-only, so `mkdir` can't create `/workspace`, and a home directory folder takes its place:

```bash
mkdir -p ~/workspace
ant beta:worker poll --workdir ~/workspace
```

An agent that uses skills needs this folder's full path in its system prompt; `echo ~/workspace` prints it. The worker's bash tool runs the system Bash 3.2 at `/bin/bash`, even when Homebrew has installed a newer Bash. Memory stores work only after you prepare the macOS host.